An online travel agency runs its booking chatbot on Claude Fable 5 under a capacity commitment with Anthropic. The engineers plan to move to Claude Fable 5.2 before the holiday rush, and they assume the commitment will cover the new model as soon as the model name changes.

That assumption is wrong. The commitment in question is Priority Tier, and support for it differs between the two models. Claude Fable 5 is supported on Priority Tier. Claude Fable 5.2 (`claude-fable-5-2`) is not.

An organization with a Priority Tier commitment therefore has to plan capacity separately when it migrates from `claude-fable-5` to `claude-fable-5-2`. For the agency, the same planning should include a check of rate limits before production traffic moves, because Claude Fable 5.2 has its own rate limit, separate from the one that Claude Fable 5.1 and Claude Fable 5 share.